The owner of a fabrication shop worries that the figure covering his machines' cost of ownership could end up in front of a customer, or be repeated in a chat his staff can see. The quote-build skill of the Claude for Manufacturing plugin treats the sensitivity of such rates as a question of storage and audience, and does not keep them secret from the skill itself. The burden rate is multiplied by hours and shown on the internal cost-basis sheet, because a cost basis the estimator can defend needs it there. It never appears on the customer-facing quote. Claude is also told never to restate it in conversation unprompted. If the rate needs mentioning at all, it is confirmed by name and its value is left out.